`MessageCreateParams.builder()` starts the parameter object for a Messages API call to Claude in the Anthropic Java SDK. Chained calls fill it in: `model(...)` takes a constant such as `Model.CLAUDE_OPUS_5_6`, `maxTokens(...)` takes a number such as 1000, and `addUserMessage(...)` takes the question as a string. After `build()` finishes the object, `client.messages().create(params)` sends it and returns a `Message`.

```java
var client = AnthropicOkHttpClient.fromEnv();

var params = MessageCreateParams.builder()
    .model(Model.CLAUDE_OPUS_5_6)
    .maxTokens(1000)
    .addUserMessage("What should I search for to find the latest developments in renewable energy?")
    .build();

Message message = client.messages().create(params);
```